**Rule scopes that affect issuer updates**

The scopes `workspace:developer` and `workspace:inference` mark a boundary in the Claude API's workload identity federation. A federation issuer (an external OIDC identity provider trusted by the organization) can back rules, and each rule has a scope. When one of those rules has a scope outside that pair, a person editing the issuer may need a Console session to make the change. The operation affected is Update Federation Issuer, which is served at `/v1/organizations/federation_issuers/{federation_issuer_id}` with the POST method.